Three questions land on the desk of an engineer at a travel-itinerary planner built on Claude: what does prompt reuse amount to in money, how much already runs as bulk overnight jobs, and what do the web lookups cost? One endpoint of the Usage and Cost Analytics API, `GET /v1/organizations/analytics/cost`, answers all three through grouping.

Grouping by `token_type` shows the prompt-cache split in dollars. Adding `service_tier` shows how much spend already goes through batch processing; a Claude Enterprise organization can't split by service tier, so that read isn't available there. Grouping by `cost_type` brings back `web_search`, `code_execution` and `session_usage` charges as their own rows.

```
group_by[]=model
group_by[]=cost_type
group_by[]=token_type
group_by[]=service_tier
```

The `amount` on each row is in cents.